Finding a break-even point under revenue growth means following revenue, net burn and cumulative cash month by month as growth compounds. In made-up figures for TechStart Inc with 15% month-over-month growth, net burn falls from $256,500 in July 2024 to $6,706 in November and -$80,788 in December, and the stated break-even point is November 2024, five months post-hire. That projection is paired with a conservative runway case that assumes flat revenue. Both cases come from `hiring_decision.md`, a sample hiring report in Anthropic's claude-cookbooks repository.